"Chat and Cowork unified" is the admin setting that turns on Unified Claude for an organization on a Claude Team plan. It is found in Organization settings > Capabilities. Unified Claude is the experience that brings chat and Claude Cowork together in one conversation, and once an admin turns this setting on, members start their conversations as a chat instead of choosing between the two.